A web developer is adding Zoom Probe SDK diagnostics to a support page. Two settings ask for the addresses of a script file and a WASM file. He has searched Zoom Marketplace for them without success and wonders where they come from.

They come from his own side. The Zoom plugin's environment variables hub, in the anthropics/knowledge-work-plugins repository, lists the two Probe SDK keys as:

```
PROBE_JS_URL=
PROBE_WASM_URL=
```

According to the hub, the values of `PROBE_JS_URL` and `PROBE_WASM_URL` come from the Probe SDK assets hosted by the developer's own app or CDN, or from bundler output paths. So he looks at where his project serves those assets, or where his bundler writes them, and enters those locations in the `.env` file. The plugin's `probe-sdk` skill has its own `references/environment-variables.md` file for further specifics.